`--message` is the flag of `ant messages create` that carries a message's role and content when the `ant` CLI calls the Claude Messages API. After installing and authenticating the CLI, a first call is:

```bash
ant messages create \
  --model claude-opus-5-6 \
  --max-tokens 1024 \
  --message '{role: user, content: "Hello, Claude"}'
```

The printed result is the full API response object, with fields such as `id`, `model`, `type`, `role`, `content`, `stop_reason` and `usage`.